**Q:** When my slow job finishes I've been appending its output to the `system` prompt, because that felt more authoritative. I'm new to async tools on the Claude Messages API. Is that okay?

**A:** Move it. Tool output belongs inside `tool_result` blocks, not in `system` prompts or plain user `text` blocks. Async tools already give you the right place: answer the slow call with a `tool_result` whose `status` is `"running"`, then send another `tool_result` for the same call when the job finishes. Treat all of that output as untrusted, because it can carry text from outside your control. This covers first results, late results, and the output of every other tool while a call is running. The practice lowers the prompt injection risk but doesn't remove it, so keep enforcing risky steps in your own code.